**The local session messages endpoint and its special 429**

`GET /v1/compliance/apps/sessions/local/{session_id}/messages`, the Claude Compliance API endpoint for messages of a session that runs on a user's machine, can return a 429 that differs from the others. On a very large session it might answer with "Server busy reading large transcripts". That response is not a rate limit and not a limit on your organization; it comes from no request budget, and only this endpoint returns it.